# Skipped repositories and failed starts in Claude Code self-hosted environments

A session in a Claude Code self-hosted environment, a public beta on Team and Enterprise plans, can use several repositories. It pushes results to one source and may only read from others. The runner, the process that hosts the session in your network, treats the two roles differently.

On a runner without a `checkout` hook, a read-only repository whose access check the git host refuses is skipped. The runner logs `[runner:warn] could not access context source` and starts on the remaining repositories. With the runner's own git credentials, the skippable refusals are a not-found answer, no credentials for the host, and failed authentication. With `--use-anthropic-git-proxy`, the skippable refusal is `access denied by the git proxy`, logged as `blocked by the git proxy`.

Other conditions stop the start: a network failure, a timeout, any other HTTP `403`, or a refusal for a repository the session pushes to. A deleted branch follows the same split, failing the session for the push source and causing a skip for a read-only source. Whenever a skip would leave no repository, the session fails. Before v2.1.228, a session in that deleted-branch situation began in an empty directory.

Skips aren't permanent. The access check repeats at every start of the session on a runner, so granting read access to the runner's git identity gets the repository cloned next time. Before v2.1.274, these refusals failed the start.

A similar line, `could not read context source`, has a different cause: repeated HTTP `429` from the git host, or repeated exit `75` from a wrapper installed as `git`. That skip applies to a read-only repository that isn't first in the session, on a runner with no `checkout` hook. A new session retries it, as does each later start.